Implicit voice attributes, successful language patterns, tone by context and anti-patterns are drawn out of transcripts by an agent named conversation-analysis. Voice attributes, messaging themes, terminology, tone guidance and examples come from brand documents by way of a second agent, document-analysis. The delegation of each input type to its own agent is how materials are processed in guideline-generation, a skill within the Brand Voice plugin that Tribe AI built for Claude Cowork.